The Compliance API's Purview sensitivity labels, a beta feature for Claude Enterprise organizations, are file classifications (Confidential is one example) that Anthropic reads out of the uploaded file itself. Because the file is where they come from, Microsoft Purview needs no setup and the organization has nothing to turn on. The same design carries a caveat: anyone who can edit the file can change or remove the label values before uploading it. Some organizations, such as those with zero data retention, don't get labels.